Choosing what to read before upgrading a Claude API integration depends on the model being adopted. Teams heading to Claude Haiku 5.5 have one guide, teams adopting Claude Sonnet 5.6 have another, and Claude Opus 5.6 has a third. A move to Claude Mythos 5.2 or Claude Fable 5.2 is covered by a fourth. Together these make up the four migration guides in Anthropic's Claude Platform documentation.